**Q: Where does the parsed structured output end up when I use a Claude message thread from Go, PHP, or Ruby?**

Each of those SDK helpers for message threads (a Claude API beta, header `message-threads-2026-08-12`) delivers it differently:

- **Go:** `Send` unmarshals the result into the struct that `Params.OutputConfig.Format.Schema` points to.
- **PHP:** if `outputConfig` names a model class, `send()` fills in `parsed` on the text blocks.
- **Ruby:** give `thread(...)` the argument `output_config: {format: MyModel}`, then read `reply.parsed_output`.

In all three, you choose the output format while creating the helper. It stays the same for the life of that helper, and a later turn can't swap it.